Long text, long menus and long key-value pairs all have ceilings in Zoom Team Chat chatbot cards. The text of a message stops at 4,096 characters. A select menu, called a dropdown, can list 100 options and no more. In a field, which pairs a key such as "Status" with a value such as "Active", the key may use up to 256 characters and the value may use another 256. The message card reference in the Zoom plugin's team-chat skill is the document that states these three limits.